The gaps list is what the Claude for Manufacturing `onboarding` skill calls "the most useful output of this skill." Claude produces it after the plant's profile has been written. Each item still missing from the setup gets three things stated: what the item is, which skills are affected, and how each of those skills degrades. The list is generated from the degradation map kept in `reference/config-profile.md`.